# Worked example: a pre-launch test table for auto-connect

A team runs an MCP server at `https://mcp.example.com` and wants it to support Enterprise Managed Auth, the feature that Claude Team and Enterprise organizations see as auto-connect. Claude posts an identity assertion (a signed JWT) to the team's token endpoint with the JWT bearer grant, and the authorization server answers with an access token or a refusal. A `resource` value can arrive as a claim in the assertion or as a request parameter.

The team registers an issuer in a test workspace, which is a customer tenant in its product, and writes down part of its test plan:

| # | Input | Expected result |
|---|---|---|
| 1 | Registered issuer, `resource` present | Right user signed in |
| 2 | Registered issuer, no `resource` | Right user signed in |
| 3 | The assertion from case 1, sent again | Refused |
| 4 | `aud` is not the authorization server's issuer | Refused |
| 5 | `resource` claim is the team's server, parameter is not | Refused |
| 6 | `resource` parameter is the team's server, claim is not | Refused |
| 7 | Claude-issued, address not verified by the service, domain not verified by the workspace | Refused |

Suppose case 5 returns a token on the first run because the handler stops checking once the claim passes. One correct value does not excuse the other, so the team validates the claim and the parameter separately.

Case 7 needs only a test organization for Claude-issued assertions, which requires no SSO, verified domain, or identity provider. The **Test connection** button in the auto-connect setup shows the assertion's decoded claims and which step failed.